Submitting, checking, reading and canceling are the four things a TypeScript program does with a batch of asynchronous Claude requests. After `import Anthropic from "@anthropic-ai/sdk"; const client = new Anthropic();`, each action has its own method: `client.messages.batches.create`, `client.messages.batches.retrieve`, `client.messages.batches.results` and `client.messages.batches.cancel`. All four belong to the Message Batches API, which at the HTTP level is served from the endpoint `POST /v1/messages/batches`.